**A shell command that prints the allowlist**

To see a Claude Enterprise or Claude Console organization's allowed IP ranges and enforcement state from a shell, send a request with an accepted credential in `ANTHROPIC_API_KEY`:

```bash
curl https://api.anthropic.com/v1/organizations/ip_allowlist \
    -H 'anthropic-version: 2026-10-21' \
    -H 'anthropic-beta: admin-ip-allowlist-2026-10-22' \
    -H "Authorization: Bearer $ANTHROPIC_API_KEY"
```

Of the two Anthropic headers shown, `anthropic-version` may be dropped, but `anthropic-beta` must stay because the endpoint is in beta. The command calls the Claude API's Get IP Allowlist endpoint, `GET /v1/organizations/ip_allowlist`.